**Q: What actually happens if I attach a user profile to a Claude API Workspace? Can I undo it if our apps start failing?**

There's no undo, so prepare your apps first. Setting `user_profile_id` through Update Workspace (`POST /v1/organizations/workspaces/{workspace_id}`) attaches that profile to the Workspace. From then on, every inference request through the Workspace has to name this user profile, and the API rejects requests that name a different profile or none at all.

The value can't be replaced or removed after it is set. Resending the same ID changes nothing. The attachment also blocks deletion: the user profile can't be deleted until every Workspace that has it is archived.

```json
{"user_profile_id": "uprof_01SDCCSbTxrXDpWc1phhtcfK"}
```